**Thinking `display: "omitted"` and silent-step counting**

With the thinking `display` value `"omitted"` on the Claude API, every `thinking` block comes back empty. That breaks a loop that counts an agent's silent tool-calling steps by checking blocks for text, because the count would be wrong. The beta quiet-agent reminder pattern therefore uses `"updates"`, under which a `thinking` block with text is a progress update. In Python, with the beta header `thinking-display-updates-2026-08-18`:

```python
thinking={"type": "adaptive", "display": "updates"}
```